**Short reply expected, no reply received**

A developer expects a two-sentence answer from the Claude API, enables thinking, and sets a small ceiling on the response's tokens to match that short answer. The request stops with no answer in it. The explanation is that thinking tokens and tool calls draw on the same ceiling as the reply text, and they can use it up first. The setting responsible is `max_tokens`, and with thinking on it needs room for all three kinds of output.